Rafael, a newly promoted engineering manager, is reading through the tool names of an add-on his team wants to use with Claude. Most fall into obvious families, but he is looking for the ones meant for plain questions and for anything that sits outside those families.

On its Claude marketplace listing, the incident.io connector names three question tools:

```
ask
ask_incident
ask_telemetry
```

It lists two further tools that belong to neither the alert, escalation, follow-up, catalog nor incident groups:

```
analysis_start
feedback
```

The listing gives these five names without individual descriptions. It does say, for the connector as a whole, that users can query telemetry from connected observability tools, analyze incident trends, and run structured operational reviews. Rafael's team can add the incident.io connector with the "Add to Claude" option on that page.